A regional newspaper's tools team keeps one notes file listing the opt-in values for three experiments: an unattended research agent, a quick model coached by a smarter one, and very long overnight outputs. A new hire asks whether one value covers all three. It does not, because each Claude Platform launch came with its own beta header, the value a request includes to use the feature.

- `managed-agents-2026-04-01` belonged to Claude Managed Agents, the fully managed agent harness launched in beta on April 8, 2026. All of its endpoints required it.
- `advisor-tool-2026-03-01` belonged to the advisor tool, launched in beta on April 9, 2026.
- `output-300k-2026-03-24` unlocked the 300k `max_tokens` cap that the Message Batches API gained on March 30, 2026, for Claude Opus 4.6 and Claude Sonnet 4.6.

The date inside each header value differs from its launch date, so the strings should be copied exactly.